Jeff Simon, T-Mobile's Chief Information Officer, compared issue tracing before and after Claude in Anthropic's December 17, 2026 article. "Before we started working with Claude, tracing issues through a transaction flow would commonly take hours, if not days," he said. He described the earlier method as manually going through logs and tracing systems and transactions, and said that with Claude and AI the company is able to do it in minutes.